A video-rendering company reserves a group of Kubernetes machines for infrastructure and marks them so that ordinary workloads stay away. The team wants the pods that link Claude to its render-queue server to run on those machines and nowhere else.

Those marks are taints, and the pods belong to the MCP tunnel stack in Claude Enterprise, which connects Claude to MCP servers on a private network. The stack's Helm chart has two values for tainted nodes, both set in `values.yaml`:

* `tolerations` lets the pods run on the tainted nodes.
* `nodeSelector` keeps the pods on those nodes.

Because this team wants the pods confined to the reserved machines, it sets both values. Running `helm show values` with the chart address lists all of the chart's values. On an install that's already running, the team applies the change after editing.